**Troubleshooting the team-habits checklist in "Introduction to Claude Tag"**

The team-habits checklist comes from the final lesson of the Claude Academy course "Introduction to Claude Tag." On it, you tick the habits that you and your team already follow with Claude in one channel. These are common snags.

**"We have many unticked rows."** That is acceptable. Nobody is expected to have gotten to everything. Tick only what you and your team really do with Claude in the channel, and let the rest be "no." Every "no" comes with one thing to try and a pointer to the course lesson on that habit.

**"Our answers differ from channel to channel."** Answer for a single channel. Ideally, choose the one where your team passes the most work to Claude, and keep that channel in mind for every row.

**"No message has appeared for us to post."** The checklist builds its message once every row is answered. Look for rows left without an answer and fill them in, whether with a tick or a "no."

**"We have the message but aren't sure what to do with it."** Post it to Claude in the channel you reviewed. It is written to get the remaining habits started with you.

**"How do we know we're done?"** Practicing this lesson is complete when two things are true: the checklist is answered for one channel, and you have posted the message to Claude that gets the first gap started.